**My understanding is that the `tools` entry in the claude-quickstarts Docker self-hosted sandbox agent has to stay exactly as shipped, and that a default toolset won't do. Have I got that right?**

Yes. The entry in `agents/sandbox-demo.md` is required, and it has to name this particular toolset:

```yaml
tools:
  - type: agent_toolset_20260401
```

The reason is where the tools run. In this demo each session gets a Docker container whose entrypoint is `ant beta:worker run`, the worker process that serves the session's tools. `agent_toolset_20260401` is the toolset that worker serves from inside the container. A server-default toolset includes tools the worker does not own, and the session stalls while it waits on them.